Customers of an appliance repair service join video calls to show a technician their broken washing machine, and some of them block camera access by mistake. Rafael, the developer, wants to notice that and display help. The Zoom Video SDK for Web emits `device-permission-change` when a device permission changes. The payload has two fields. `name` identifies the device as 'microphone' or 'camera', and `state` is 'granted', 'denied' or 'prompt'. The Zoom plugin for Claude includes this listener in its event-handling guide:

```javascript
client.on('device-permission-change', (payload) => {
  const { name, state } = payload;
  // name: 'microphone' | 'camera'
  // state: 'granted' | 'denied' | 'prompt'
  console.log(`${name} permission: ${state}`);
});
```

Rafael can show his help text when `name` is 'camera' and `state` is 'denied'. Plugging in or removing hardware triggers a different event, `device-change`.